**Is Claude Code's agent view only a monitor? I figured I'd have to start sessions somewhere else and just watch them there.**

It does more than monitor. Agent view in Claude Code lets you dispatch sessions, watch their state, and attach to a session when it needs you. All of this happens on one screen for background sessions, which you open with:

```
claude agents
```

A session you dispatch from agent view moves into a worktree of its own, meaning a separate git checkout, before it edits files. The feature is meant for several independent tasks that you hand off and check back on later. Keep in mind that agent view is a research preview.